**Is there a shortcut to a rubric when my team can recognize a great spreadsheet model but can't articulate why it's great?**

Yes: start from a spreadsheet that everyone already agrees is right. For an outcome in Claude Managed Agents (beta), you can have Claude analyze a known-good artifact and then turn that analysis into the rubric. The rubric is the Markdown list of criteria that a separate grader uses to score each iteration of the agent's work, and `user.define_outcome` requires one.

When you convert the analysis, phrase every observation as an explicit, gradeable criterion, because the grader scores criteria independently and vague ones make the loop noisy. Pass the result inline as `{"type": "text", "content": ...}`, or upload it once with `client.files.upload(...)` and reference it as `{"type": "file", "file_id": ...}` to reuse it across sessions.